# Design note: where startup work belongs in a Claude Code cloud session

When preparing a repository for Claude Code cloud sessions, a team has three places to put what a session needs at startup. This note assigns a job to each.

**The setup script: installs that are quick and portable.** The cloud environment's setup script runs after the repository is cloned. Two assumptions from local development can make it fail. One is that a file or path exists, when a fresh clone doesn't contain it. The other is that a command is invoked the same way everywhere, when Ubuntu may require a different invocation than your own machine. Review each line against both.

The script is also limited in time, with roughly five minutes to build the environment cache. Pulling large Docker images, syncing full dependency trees, and downloading model weights are the kinds of steps that often exceed that limit, particularly when they run in sequence.

**A SessionStart hook: the largest downloads.** Take the biggest downloads out of the setup script and have a SessionStart hook launch them in the background. The session becomes usable while they are still finishing, and the script is easier to keep under five minutes.

**CLAUDE.md: what Claude should know.** Instructions and context that should persist belong in CLAUDE.md, which loads at the start of every Claude Code session.

**Applied to a machine learning repository.** The package installs stay in the setup script, the model weight download moves to the hook, and CLAUDE.md records the project's conventions along with a note that the weights download in the background.